An IT manager at a manufacturing company learns that some developers switch Claude into a mode that sidesteps the permission policy when they are in a hurry. So far his only defense is a line in the onboarding guide asking people not to.

Claude Desktop on 3P, the app running in third-party mode, has a managed-configuration key that removes the option. `disableBypassPermissionsMode` is a boolean, shown in the app as "Disable bypass permissions mode" and available since version 1.46388.1. Set to `true`, it removes the bypass permissions mode from both Code sessions and tasks, so Claude always follows the permission policy.

The key is off by default, so the manager has to set it deliberately. It also turns off the "Skip all approvals" mode for tasks, which the `skipApprovalsEnabled` key would otherwise allow.